The source-management skill of Anthropic's Enterprise Search plugin classes "Who works on..." and "Who knows about..." as people queries. Its order starts with chat, for message authors and channel members. The task tracker is second for task assignees, and cloud storage third for doc authors and collaborators. CRM ranks fourth, supplying account owners and contacts, and email is fifth for its participants. The order governs weighting and does not drop any connected tool.